**Getting more than 20 roles in one response**

A Claude Enterprise organization that lists its RBAC (role-based access control) Roles through the Claude API receives a page size of 20 when it specifies nothing. Any page size from 1 up to 1000 can be requested instead. On the beta List RBAC Roles endpoint, which only Claude Enterprise organizations can use, that choice is made with the optional `limit` query parameter. The largest allowed page is requested like this:

```
GET /v1/organizations/rbac_roles?limit=1000
```